**Q: Our backend calls Claude and blocks until the reply arrives. What should we change in our infrastructure before moving to Claude Fable 5?**

Plan for much longer turns. With Claude Fable 5, hard tasks at higher effort can keep one request running for many minutes, and autonomous runs can stretch to hours. Before you migrate, adjust three things to suit those durations:

- Client timeouts
- Streaming
- Progress indicators shown to users

Then reconsider the blocking design itself. Your harness, the code that drives the model's runs, can be restructured to check on runs asynchronously instead of waiting on them. A scheduled job that looks in on each run is one way to do this.